**Troubleshooting: regex tool search doesn't surface the tool you expected**

*Applies to:* the Claude API tool search tool, variant `tool_search_tool_regex_20251119`, in which Claude writes Python `re.search()` patterns to discover tools marked `defer_loading: true`.

**Symptom.** A suitable deferred tool is in your `tools` array, yet Claude's search doesn't find it.

**First, check whether the search ran.** A 200 status doesn't prove that it did, because execution failures are reported in the body:

```json
{
  "type": "tool_search_tool_result",
  "tool_use_id": "srvtoolu_01ABC123",
  "content": {
    "type": "tool_search_tool_result_error",
    "error_code": "invalid_tool_input",
    "error_message": "Invalid regular expression pattern: missing ) at position 1"
  }
}
```

The code `invalid_tool_input` marks invalid input, such as a malformed regex or a pattern longer than 200 characters. With `unavailable`, the search couldn't run, for instance because of a timeout. With `too_many_requests`, tool search operations exceeded their rate limit. You won't see `execution_time_exceeded` from tool search, although the API defines it.

**If the search ran, compare the pattern with the tool's text.** The cause is a pattern that matches none of four fields: tool name, description, argument names, and argument descriptions. Read all four. Then take the `pattern` from the `input` of the `server_tool_use` block, which records Claude's search call, and try it in Python:

```python
import re; re.search(r"your_pattern", "tool_name", re.IGNORECASE)
```

Rule out capitalization, since matching ignores case.

**Fix.** On models that support tool search, such as `claude-opus-5-5`, Claude searches with broad patterns like `".*weather.*"` instead of exact matches. Put common keywords in the tool's description so that such patterns hit it.